`prompts/03-stress-test.md` in Anthropic's Claude Code Migration Kit makes Claude check `.claude/settings.json` before any fan-out and forbids installing or overwriting it. Three outcomes are defined. If the file is missing, Claude stops and waits, either telling the user to install `templates/settings.json` or recording the user's explicit waiver in the deviation log. If it exists with deny rules for the migration's expensive commands, Claude proceeds silently. If it has no deny rules at all, or Claude cannot tell whether the user sanctioned its contents, Claude halts and asks.